A ferry operator has working TypeScript code that gets Claude to return lost-booking details in a fixed JSON shape. Its harbor systems run on C#, Java and Go, and the engineers porting the call can't find the helper name they already know.

The feature is structured outputs on the Claude API, which makes Claude's response follow a JSON schema sent with the request. A raw schema, one written as plain JSON, goes in the output config's format in all four SDKs. Only the names change:

- TypeScript: `output_config.format` takes the result of `jsonSchemaOutputFormat()`.
- C#: an `OutputConfig` whose `Format` is a `JsonOutputFormat`.
- Java: an `OutputConfig` built with `.format(...)` around a `JsonOutputFormat`.
- Go: an `anthropic.OutputConfigParam` whose `Format` is an `anthropic.JSONOutputFormatParam`.

Go spells it `JSON` in capitals, while C# and Java use `Json`. With a supported model such as `claude-opus-5-6`, every object in the schema needs `additionalProperties` set to `false`.